**When does `refresh_connection()` really refresh?**

*Called it twice, got the same token back. Bug?*

That's intended. In Anthropic's Python sample for Linked billing (Claude Platform OAuth beta), `refresh_connection(connection_id, *, force=False)` is meant to run from a schedule and returns `(access_token, expires_at)`. A connection is the record tying a customer's Claude organization to one of your user profiles. While the stored access token has more than 10 minutes left, the function hands it back without contacting `auth.claude.com`:

```python
REFRESH_MARGIN_SECONDS = 600

if not force and tokens.expires_at - time.time() > REFRESH_MARGIN_SECONDS:
    return tokens.access_token, tokens.expires_at
```

To renew a token that's nowhere near expiry, call `refresh_connection(connection_id, force=True)`. Schedule the normal call more often than every 10 minutes per customer so that a run always lands inside the margin.